A full year separates release from the earliest possible retirement for one legacy Claude model: it launched on September 1, 2026, and it will be retired no sooner than September 1, 2027. A team planning its migration timeline can count on the model not being retired before that second date. The model in question is Claude Fable 5.1, identified as `claude-fable-5-1` on the Claude API.